`agent:`, `environment_id:`, `async_tools:` and `title:` are the keywords in a basic Ruby call to `client.beta.sessions.create`, the beta method that starts a Claude Managed Agents session. `agent:` takes a hash with `type: "agent"`, the agent's ID and its version. `environment_id:` names an environment created earlier. `async_tools:` is set to `{type: "enabled"}`, and `title:` labels the session. The agent and the environment already exist and are both referenced by ID.

```ruby
session = client.beta.sessions.create(
  agent: {type: "agent", id: agent.id, version: agent.version},
  environment_id: environment.id,
  async_tools: {type: "enabled"},
  title: "Quickstart session"
)
puts "Session ID: #{session.id}"
```